**I keep seeing "Generative Engine Optimization" in connection with Gradial, and I'm new to this. It's just advice on writing pages for AI models instead of people, right?**

That is mistaken on two counts. As Anthropic's case study on Gradial describes it, Generative Engine Optimization is work in which Gradial helps brands structure web content for two audiences: human visitors and the AI models that reference that content. People remain part of the audience. The offering also goes beyond advice, because execution is built in. Gradial, an AI-native platform for enterprise marketing operations, was expanding Claude's role in this area when the case study was written.